If a user turns down Claude's request to change something in an MCP App, the app's tool is never called, and the error result that goes back to Claude says so. Asking first is the default for app tools, the tools a view registers so that Claude can alter what's on screen. A user who doesn't want to be asked each time may find an option on the prompt that lets later calls to that tool proceed without a question. That saved choice is named **Always allow**.